A backend engineer maintains two very different repositories, a billing service and a static documentation site. He has a tool that assigns models to helper agents and wants each repository to carry its own adjustments, suited to the code inside it.

With the Abo Fles plugin from the Claude marketplace, the command for this is `/init`.

```
/init
```

It adds an Abo Fles override block to the current project's CLAUDE.md file. The block comes with tier suggestions, and those suggestions are based on what the code does. Because `/init` writes to the CLAUDE.md of the project it is used in, the engineer would run it once in the billing service and once in the documentation site, giving each file its own override block.